Claude Opus 5.6 (`claude-opus-5-6` on the Claude API) was released on December 21, 2026. Its lifecycle status is Active (latest). Retirement is given as a lower bound and not as a fixed day: Anthropic will retire Claude Opus 5.6 no sooner than December 21, 2027, which is one year after its release date.